**Finding past events in Datadog**

Looking up Datadog events can be done three ways, per the datadog-api skill in Anthropic's claude-tag-plugins repository. A JSON body with a `filter` (`query`, `from`, `to`), a `sort` such as `-timestamp`, and a `page` (`limit`, `cursor`) goes to `POST /api/v2/events/search`. If query params like `filter[query]` are preferred, the identical search is available at `GET /api/v2/events`. A v1 stream query, bounded by Unix-second `start` and `end` and also accepting `priority`, `sources`, `tags` and `unaggregated`, lives at `GET /api/v1/events`.